**Q: Our Claude setup uses a customer-managed key. Any catch if structured outputs are our main guardrail for staying non-promptable?**

Yes, there's one to look into first. Using a customer-managed key disables or alters certain Claude features, and with some models structured outputs are among the features affected.

That matters because the guardrail depends on the feature: Claude returns values, such as product IDs, that your code looks up in place of showing free text. A non-promptable offering needs limits that the product actually enforces, so find out what the customer-managed key turns off or changes for the model you run before you build your limit on structured outputs.